**Briefing: the Reddit Ads Optimizer – Automations.app plugin**

Reddit Ads Optimizer – Automations.app is a plugin that appears in the Claude marketplace on claude.com and can be added to Claude from its listing. It packages nine skills for working on Reddit Ads. Each skill handles a defined task, and all nine are described as read-only.

According to the marketplace listing, the plugin covers four kinds of work:

- auditing Reddit Ads;
- reviewing community and keyword targeting;
- drafting transparent Reddit ad creative;
- diagnosing Reddit Pixel, Conversions API, attribution, CPA and budget pacing.

Two of the nine skills show how the plugin handles the reviewing and planning parts of that work. The skill named `reddit-ads-ads-policy` takes Reddit paid ad copy, the claims made in it, the audience context and the disclosures, and reviews them against official policy. Its subject is the ad itself and the setting in which it runs.

The skill named `reddit-ads-action-plan` works at the level of decisions. The listing says that it will "Turn Reddit Ads evidence into a prioritized human-reviewed action plan." The input is evidence about the ads, the output is an ordered list of actions, and a person reviews that list.

For an advertiser deciding whether to install it, the listing's verbs describe the scope: audit, review, draft and diagnose, carried out through nine read-only skills.